**Do Amazon Bedrock and Google-managed Claude models retire on Anthropic's dates?**

*Chatty question from a confused ops person: Anthropic lists a Claude model as retired, yet a colleague swears it's still offered on Amazon Bedrock. Can both be true?*

Both can be true. Amazon Bedrock and Claude Models on Google Cloud (Google managed) are partner-operated platforms. They set their own retirement schedules, so a model's lifecycle status and its dates can differ from those on platforms Anthropic operates.

Claude Sonnet 4.5 shows this: it was retired on Anthropic-operated platforms on November 30, 2026, and is available as a deprecated model on Amazon Bedrock (`bedrock-runtime`). For your deployment, consult the matching model table. There is one for Amazon Bedrock (`bedrock-mantle`), one for Amazon Bedrock (`bedrock-runtime`), and one for Claude Models on Google Cloud (Google managed).